**Strict tool use and zero data retention**

Strict tool use, switched on by `strict: true` on a tool, runs through the same grammar pipeline as Claude's structured outputs (responses that follow a JSON schema). It therefore comes under the same "qualified" zero data retention eligibility. Only the schema is cached, for up to 24 hours since last use, while prompts and Claude's outputs are not stored. Restrictions apply to Covered Models.